**KMS-held signing key for agent tokens on self-hosted Claude Managed Agents: supported? What identifier does it want?**

Yes, with two providers. Set `agent_identity.kms_key.provider` (`CMA_AGENT_IDENTITY__KMS_KEY__PROVIDER`) to `aws_kms` or `gcp_kms` to name the key management service that holds the key. Setting a provider makes `agent_identity.kms_key.key` (`CMA_AGENT_IDENTITY__KMS_KEY__KEY`) required, and its format depends on the provider:

* With `aws_kms`, give the ARN of the key.
* With `gcp_kms`, give the resource name of one key version. The name has to identify a specific version.

Because the self-hosted server accepts exactly one place for the agent token signing key, leave `agent_identity.key_file` and `agent_identity.key_secret` unset when you use `kms_key`. You still need `agent_identity.issuer`, the `https://` URL for the tokens' `iss` claim.